Lucía maintains a warehouse system in which Claude's tool calls adjust stock counts. She has wrapped every call in hand-written checks, worried that a quantity might arrive in the wrong form or a call might name a function she never defined.

The Claude Messages API offers an optional boolean named `strict` on tool definitions in the `tools` array. When it is `true`, it guarantees schema validation on tool names and inputs, the two things that Lucía has been checking herself. She adds it beside the `input_schema`, the JSON schema that defines the tool's input:

```json
{
  "name": "adjust_stock",
  "description": "Change the stock count for one product.",
  "strict": true,
  "input_schema": {
    "type": "object",
    "properties": {
      "sku": { "type": "string" },
      "quantity": { "type": "number" }
    },
    "required": ["sku", "quantity"]
  }
}
```

Because the field sits on each definition, she sets it on every tool that needs the guarantee.